**Outcome table for testers of a Claude insurance chatbot prototype**

How well a support prompt performs is hard to tell until it has been deployed in a test production setting and evaluated. Anthropic's car insurance example provides a small app for that purpose, combining the prompt, the Anthropic Python SDK and a Streamlit chat interface. Testers can sort what they observe by tracing `process_user_input`, the method that receives each typed message.

The method looks at `response_message.content[-1].type`, the type of the last content block in Claude's response. The value `"tool_use"` means Claude is asking the application to run a tool.

| Situation | What the method does |
|---|---|
| The last block is not `"tool_use"` and a text block exists | It returns the first `"text"` block. |
| The last block is `"tool_use"` | It runs the tool, makes a follow-up API call, and returns the first text block of that response. |
| `messages.create` throws on either call | The exception is converted to `{"error": str(e)}`, and the method returns a string beginning "An error occurred: ". |
| The response has no text block to return | It raises `Exception("An error occurred: Unexpected response type")`. |

The last two rows share wording but behave differently. One is a return value that the interface shows like any reply, and the other is a raised exception.

Two observations in the second row are expected with the example code. The quote tool's Python function, `get_quote`, is a stub that calls `time.sleep(1)`, which adds a simulated one-second delay, and then returns 100, the monthly premium in USD, whatever the vehicle or driver. Testers will see real premiums only after the function is changed to get the quote from an HTTP endpoint or a database.